**`amount`, `list_amount` and `currency`**

`amount` and `list_amount` are the two money fields on each row of `GET /v1/organizations/analytics/user_cost_report`, the legacy Get Per-User Cost endpoint for Claude Enterprise plans. `amount` is the cost after discounts and before credits. `list_amount` is the list-price cost before any discount. Both are strings expressed in fractional cents, so `"1250.5"` means 1,250.5 cents, or $12.505. The accompanying `currency` field gives the currency code and is currently always `"USD"`.